**Does the advisor "Hard rule" apply to trivial edits?**

*Surely a one-line fix skips the mandatory advisor call? And does running `grep` trigger it?*

One-line fixes are covered; `grep` is exempt. The rule appears in two system prompts that Anthropic suggests for the advisor tool (beta, Claude API): the alternative coding prompt for Claude Haiku 4.5 and the checkpoint for under-calling Opus executors. It makes the executor consult the stronger advisor model before changing state, however easy the job:

```text
Hard rule: your first write_file, edit_file, or state-changing bash call on a task must be preceded by an advisor call in the same or an earlier turn. Read-only orientation commands (ls, cat, grep, find) are not state-changing. This is a checkpoint, not a difficulty judgment. It applies to one-line edits too.
```